**Pinned to `claude-opus-4-5-20251101` for now. Must I upgrade to get tool input streamed without buffering?**

No upgrade is needed, because that model supports fine-grained tool streaming. The feature sends a tool's input to your client as it is generated, skipping server-side buffering and JSON validation. Six Claude 4-series models support it:

- `claude-opus-4-8`
- `claude-opus-4-7`
- `claude-opus-4-6`
- `claude-opus-4-5-20251101`
- `claude-sonnet-4-6`
- `claude-haiku-4-5-20251001`

On any of these, set `eager_input_streaming` to `true` on the user-defined tool and enable streaming on your Claude API request. Be ready for partial or invalid JSON, since the input reaches you unvalidated.